**My impression is that Anthropic's stance on responsible AI actually weighed on Quantium's decision to go with Claude. Accurate?**

Yes, according to Ben Chan, Chief Operating Officer at Quantium. In Anthropic's case study on the data analytics and AI consulting company, Chan said: "The alignment between Anthropic's focus on responsible AI development and our own ethical standards was crucial in our decision." He also pointed to capability and security, saying that Claude processes complex information quickly while protecting sensitive data. In his view, Claude combines powerful analytical capabilities with careful attention to security and ethics.